**Cloudinary connector: folder tools**

The Cloudinary connector for Claude comes with four folder tools, shown on its Claude marketplace listing as `create-folder`, `move-folder`, `delete-folder` and `search-folders`. The first three use the singular word folder, while the search tool uses the plural, folders. They sit in the same list of 22 tools as the connector's upload, download, listing and asset search tools.